**GCP project, linking to Anthropic: which identifier, who runs the setup, what access is granted?**

Taking those in order for Anthropic's Verification Portal: enter the project ID, not the project number. A project owner runs the setup that the portal displays, inside the project you entered. The setup gives Anthropic read-only access to two things, the project's basic details and its IAM policy.

One detail can confuse people afterward. Although the link form takes the project ID, the portal lists a linked Google Cloud project by its project number, so the entry on your linked accounts page shows a different identifier from the one you typed. If you aren't a project owner yourself, send the commands to someone who is.